Between 3,667 and 6,050 hours a year were saved at a large health system of 14 hospitals that abstracts registry data from more than 22,000 surgical cases annually. Complex cases fell to 90 minutes from five or six hours, routine ones fell to 15-22 minutes from 30, and the data quality score known as Inter-rater Reliability held consistently at 99%. Anthropic's case study attributes these results to Lighthouse, the platform that Carta Healthcare built on Claude.